**Three places to look for the ending of a Claude stream, and the one that works**

A chat interface that streams replies from the Claude Messages API may want to label a reply as cut off once it finishes. The label depends on `stop_reason`, the field explaining why generation ended. Looking at the first event, `message_start`, gives only `null`. Looking at any other event except one gives nothing, because the field is not provided there. The real value, for example `max_tokens` for a reply that hit its limit, arrives in the `message_delta` event.